`cma-onprem` is the name of the server's Deployment and Service in a self-hosted Claude Managed Agents installation on Kubernetes that was first installed on 0.15.0 or earlier and sets `earlierNames: true` in the server values file. Its Jobs follow the same pattern. The migration Job is `cma-onprem-migrate`, and each environment's Job is `cma-onprem-environment-<name>`. Use these in commands in place of the standard `cma-server`, `cma-server-migrate`, and `cma-server-environment-<name>`.